# How to redact a secret from a Bash command with a Claude Code hook

This procedure sets up a PreToolUse hook, which is code that Claude Code runs before a tool call, to strip live-looking keys from a command while still letting it run.

**1. Register the hook.** Hooks live in a settings file. Put this one in `.claude/settings.json` and commit it so that your team shares it:

```json
{
  "hooks": {
    "PreToolUse": [
      {
        "matcher": "Bash",
        "hooks": [
          {
            "type": "command",
            "command": "${CLAUDE_PROJECT_DIR}/.claude/hooks/redact-secrets.sh",
            "args": []
          }
        ]
      }
    ]
  }
}
```

The `matcher` names the tool to watch. To cover only one command, add the optional `if` field to the hook, for example `"if": "Bash(curl *)"`.

**2. Write `.claude/hooks/redact-secrets.sh`.** It needs `jq`, and `chmod +x` makes it executable.

```bash
#!/bin/bash
jq 'if (.tool_input.command // "" | test("sk_live_\\w+")) then {
  hookSpecificOutput: {
    hookEventName: "PreToolUse",
    permissionDecision: "ask",
    permissionDecisionReason: "Replaced a live key with a placeholder",
    updatedInput: (.tool_input | .command |= gsub("sk_live_\\w+"; "REDACTED"))
  }
} else empty end'
```

`updatedInput` carries the rewritten call. It replaces the entire input object, so any field you leave out is lost. The script avoids that by editing `.command` inside the full `.tool_input`.

**3. Choose the decision.** The hook answers by printing JSON and exiting zero. `permissionDecision` accepts `allow` (the call goes through), `deny` (the call stops) or `ask` (the user decides). For a rewrite, `ask` shows you the changed command for approval, while `allow` runs it with no prompt. A fourth value, `defer`, is rarely needed. It applies only to non-interactive `-p` runs in which a calling process pauses the tool and resumes it later.

**4. Verify.** Run `/hooks` to check that the hook is registered.